A community newsletter editor is writing about how the Model Context Protocol (MCP) got rules for retiring old features. He wants to know whether one author invented them or whether maintainers had agreed first, and he needs dates.

SEP-2596, the Specification Feature Lifecycle and Deprecation Policy authored by Den Delimarsky and created 2026-04-17, records the consensus. The direction was agreed at the NYC maintainer meeting on March 31, 2026. It was confirmed at the Core Maintainer meeting on April 1, 2026, which recorded "formal versioning status and SDK deprecation cycle (direction agreed, mechanics TBD)."

The editor can report that maintainers settled the direction at those two meetings, with mechanics still open, before the SEP was created. For community demand he can cite discussion #2177, asking when SSE removal will happen, and discussion #1980, asking to sunset an outdated backwards-compatibility requirement.